**Q: Passing `organization_id` when listing a connector's RBAC roles sometimes gives 400 and sometimes 404. What's the difference?**

On the List Connector RBAC Roles endpoint of the beta Connectors API for Claude Enterprise, a 400 points at the format: the `organization_id` value is neither a UUID nor an `org_`-prefixed ID. A 404 tied to this parameter has three possible causes:

- The organization is not a child of the key's parent organization.
- The Connectors API is not available in that organization.
- A key limited to its own organization passed another organization's ID.

Separately, omitting the header `anthropic-beta: ce-connectors-2026-09-16` also returns `404`, so rule that out before investigating the organization or the key.